To teach Claude when a task applies and how to carry it out, a plugin developer writes the instructions in Markdown beneath frontmatter that sets `name` and `description` between `---` lines. If the plugin includes an MCP connector, the steps may call its tools, such as `get_policy` below. Without a connector, those tool calls should be omitted. The resulting file is a skill, saved in the Claude plugin at `skills/<skill-name>/SKILL.md`, here `skills/file-expense/SKILL.md`:

```markdown
---
name: file-expense
description: File an expense report. Use when the user mentions a receipt, reimbursement, or expense, or asks to submit spending for approval.
---

If the amount is over the user's approval limit (check with `get_policy`), add their manager as approver before submitting.
```